**Q: Why do I see two different words-per-million-tokens figures for Claude? One place says 555k, another 750k, and I can't tell which to trust.**

Both are right, for different models. A tokenizer splits text into the tokens that a model counts, and Claude's current one was introduced with Claude Opus 4.7. On it, 1M tokens holds roughly 555k words, or about 2.5M Unicode characters. Models that came before it fit about 750k words in 1M tokens. For Claude Mythos 5.2 or Claude Fable 5.2, size your documents with the 555k figure. You may also meet a third rule of thumb, which puts 200k tokens at roughly 150k words. All of these numbers are approximations.